**Q: Hookify rules: what format, and where do they live?**

In the hookify plugin from Anthropic's claude-plugins-official repository, a rule is a markdown file that opens with YAML frontmatter, the block of settings between two `---` lines. The file defines two things: the patterns to watch for, and the message to show when one of those patterns matches.

Rules are stored under this path, with the rule's own name filling the placeholder:

```
.claude/hookify.{rule-name}.local.md
```

A rule about dangerous `rm` commands, for instance, could be saved as `.claude/hookify.dangerous-rm.local.md`. The file sits in the `.claude/` directory, begins with the `hookify` prefix and ends in `.local.md`.